# Glossary: five Claude Managed Agents terms met when launching a session

These entries cover terms that appear in TypeScript code under `client.beta` when a session is prepared and started.

**`github_repository` resource.** A repository attached through the `resources` array of `client.beta.sessions.create`:

```typescript
{
  type: "github_repository",
  url: "https://github.com/owner/repo",
  mount_path: "/workspace/repo",
  authorization_token: process.env.GITHUB_TOKEN,
  checkout: { type: "branch", name: "main" },
}
```

The token here comes from an environment variable, `mount_path` gives the location, and `checkout` selects `main`.

**`input_schema`.** The declaration of a custom tool's arguments. A tool named `run_tests`, described as "Run the test suite", accepts one mandatory string:

```typescript
input_schema: {
  type: "object",
  properties: {
    test_path: { type: "string", description: "Path to test file" },
  },
  required: ["test_path"],
}
```

**Stream-first.** The practice of opening a session's event stream and sending the message only afterwards. Earlier events are not delivered to a stream opened later, so a client that sends first can miss some.

**`unrestricted`.** The networking mode of an environment for jobs whose websites are unknown in advance. Its reach is wider than the `web_search` and `web_fetch` tools: everything in the sandbox gets full egress. It should be offered to the user with that warning rather than selected on their behalf, and a sandbox using it should hold no secrets or sensitive files. The alternative, `limited`, relies on a list of hosts in `allowed_hosts`.

**`user.define_outcome`.** The default opening event when a session exists to produce one checkable thing, for instance a PR, a report or another artifact. It takes the place of `user.message` at kickoff, and the two are never sent together. A developer asking for a finished PR starts with this event, whereas a plain request such as "Review the auth module" can be sent as `user.message`.